**Checked the model ID three times and it's spelled right. Claude Models on Google Cloud (Anthropic managed) still says `not_found_error`. Is my IAM role wrong?**

The status code points elsewhere. On Claude Models on Google Cloud (Anthropic managed), a 404 `not_found_error` for a model means your organization doesn't have access to that model. The fix is to use another model.

Google-side problems, such as a missing `roles/claude.user` role or `claude.googleapis.com` not being enabled on the project, are what you check for a 403. The organization in question is the new Anthropic organization that setup created, separate from any your company already had. When you swap models, use the Claude API's ID format, such as `claude-opus-5-6` or `claude-sonnet-5-6`, with no prefix and no `@` date separator.